**Q: To get the context window size from a Claude beta Messages API response, I just take the final element of `usage.iterations`. That always works, doesn't it?**

Not always. The final element can be a `compaction` entry, and the context window size should not be derived from a `compaction` entry even when it comes last. Such an entry counts the tokens of the server-side request that summarizes the context being closed, and those counts can be far smaller than the context itself.

Select by type instead of by position. Find the last entry whose `type` is `"message"`, which represents a model sampling iteration, and calculate the context window size from that entry.